Confirming that a credential was really removed takes one more step than confirming other deletions in the Claude Tag API (beta, Claude Enterprise only). Someone may have replaced the secret in claude.ai, which gives the credential another ID and makes the old ID unresolvable. Fetch the Claude Tag Bundle's credential list and search for matching name and hosts first. For other resources the reasoning is shorter: a `DELETE` that failed with `503` and then returns `404` when resent refers to something that no longer exists.